When counsel drafts the fact section of an MSJ brief, the material often comes directly from the rows of an element chart that are marked as supported. For this reason, the `/claim-chart` skill in Anthropic's claude-for-legal `litigation-legal` plugin, which builds element charts for civil causes of action and defenses, names `litigation-legal:brief-section-drafter` among the skills that it relates to.